A coding agent may have to log in to an MCP server and also run a CLI or SDK that expects an API key. Both kinds of secret have the same home in the Claude Managed Agents beta. Each one is stored as a credential, and its type is `mcp_oauth`, `static_bearer` or `environment_variable`. The feature that keeps these credentials is called Vaults.